**Q: Agents and tokens for the migration kit's toml port?**

A: Run 1 of the Claude Code Migration Kit, which ported toml 0.10.2 from Python to TypeScript on 2026-06-10, spent about 1.1M subagent tokens. Its RUN-NOTES.md lists this agent topology:

- 1 inventory proposer
- 2 skeptic reviewers, working in separate contexts on disjoint batches
- 1 fix agent
- 2 bakeoff translators, whose translations were compared, with translator B quarantined in a scratch directory outside the repo
- 1 diff inspector
- 3 implementers

The target was a small one of 5 files and 1,425 lines, and the run skipped Step 3's pass of two adversarial reviewers per file for budget reasons.